A finance team that wants Claude connected to market data from Morningstar, PitchBook, FactSet, LSEG, S&P Global, Daloopa, Moody's or Aiera will find those connectors under a single industry solution. Its name is Claude for Financial Services. Besides the connectors, which link Claude to external data sources, it supplies workflows, prompting strategies and skills (reusable instruction sets for specialized work) that a Claude Enterprise administrator can share with the team.